A hospitality group has linked Slack, Google Drive, and Jira to Claude. Its systems manager, Omar, wants front-desk supervisors to use Slack but not Jira, and his current method is a reminder email asking them to stay out.

Connector permissions on Claude Enterprise custom roles handle this directly. Connectors are the apps and services connected to the organization, and connector permissions control which connectors, and which tools on those connectors, a role can use. They differ from capabilities, which cover Claude's built-in features such as chat or web search.

Omar goes to Organization settings > Roles, opens the supervisors' role, and selects the Connectors tab, which sits next to the Capabilities and Permissions tabs in the role editor. There he sets Jira to "Blocked" and leaves Slack available. The settings apply only to members whose role is set to "Custom."